An agency developer runs one assistant for many restaurant clients on Claude through Vertex AI. All clients share the same booking tools, but each has its own system prompt. In her logs, some responses report stored content being read and new content being stored at once, and she suspects a bug.

This is normal behavior for prompt caching. A single request can show both cache reads and cache writes. When the tool schemas stay the same and the system prompt changes, Claude reads the tools from the cache and writes the new system prompt to it, so `cache_read_input_tokens` and `cache_creation_input_tokens` can both appear in the usage field.

One condition applies. That partial read happens only when the tools alone reach the minimum cacheable length, because a cache breakpoint whose content up to that point is under the minimum writes nothing.